# Worked Example: An Activity Log Built from Zoom Video SDK Events

Suppose a browser app using the Zoom Video SDK for Web needs a log of captions, reactions and connection problems. The SDK is event-driven, so each entry type maps to a listener on `client`, the object from `ZoomVideo.createClient()`. The code follows the Zoom plugin's reference in `anthropics/knowledge-work-plugins`.

**Captions.** Live transcription is turned on through its own client, and the text arrives on the main client. Each `caption-message` payload has a `displayName` and the caption `text`.

```javascript
const transcriptionClient = client.getLiveTranscriptionClient();
await transcriptionClient.startLiveTranscription();

client.on('caption-message', (payload) => {
  console.log(`${payload.displayName}: ${payload.text}`);
});
```

Calling `await transcriptionClient.stopLiveTranscription()` turns the feature off again.

**Reactions.** These travel over the command channel, which is meant for custom messages. A sender obtains `client.getCommandClient()` and calls `await commandClient.send(JSON.stringify(reaction))` with an object such as `{ type: 'reaction', emoji: '👍' }`. The receiver guards the parse, since a message may not be JSON.

```javascript
client.on('command-channel-message', (payload) => {
  try {
    const data = JSON.parse(payload.text);
    if (data.type === 'reaction') {
      console.log(`${payload.senderName} reacted with ${data.emoji}`);
    }
  } catch (e) {
    console.log('Non-JSON message:', payload.text);
  }
});
```

**Connection quality.** The real-time `network-quality-change` event gives a `type` (`'uplink'` or `'downlink'`) and a `level` on a 0-5 scale whose top value, 5, is best.

```javascript
client.on('network-quality-change', (payload) => {
  if (payload.level < 2) {
    console.warn(`Poor ${payload.type} network quality: ${payload.level}`);
  }
});
```

With this threshold, an uplink reading of 1 prints "Poor uplink network quality: 1", and a reading of 2 prints nothing.